To find out which Config settings a specific person gets in Claude for Government, and why, an administrator can use a table that lays out all settings across every level of the chain. Entering the person's name in the search box above it brings up the settings that apply to them, and selecting any row traces how the final value came about. The table opens from the Config page with **Compare config across levels**.